Demand-letter posture, discovery stance, chronology framing and risk calibration all change depending on whether a lawyer is asserting claims or responding to them. If each skill in Anthropic's litigation-legal plugin had no record of the user's usual side, it would need to ask on every run. The practice profile CLAUDE.md avoids that by carrying a default. The default comes from a question about which side the user mostly represents, posed during the `cold-start-interview` skill in the anthropics/claude-for-legal repository.